**Claude Docs, Claude Slides, and Claude Design compared**

On September 16, 2026, Anthropic introduced two new tools, Claude Docs and Claude Slides, and changed where a third, Claude Design, could be used.

| Tool | Status on September 16, 2026 | What it is for |
|---|---|---|
| Claude Docs | Newly launched | The user asks for a document and writes it together with Claude. |
| Claude Slides | Newly launched | The user asks for a presentation and Claude drafts the slides. |
| Claude Design | Existing tool, newly working inside Claude conversations | Anthropic built it for visual work. |

**Where they differ.** Docs is described as joint writing, while Slides begins with a draft from Claude. Design is the only one of the three that already existed on its own, and Anthropic said that standalone use of Claude Design would keep working as before.

**What they shared at launch.** All three were in beta on paid plans, and Enterprise admins chose when to turn them on for their organizations.

**Working with the output.** For the documents and presentations that Claude produces, Anthropic listed three options: editing directly, presenting straight from Claude, and downloading as PowerPoint or PDF. Anything made with Design, Slides, or Docs lives at one shareable link, and that link opens on a phone. Changes can be made in two ways. The user can select an element and move it, or can tell Claude what should be different.